**Q: My Python tools return dicts, lists, sometimes plain numbers. What goes in `content` when I reply to a PTC tool call?**

The Claude Cookbook's tutorial on programmatic tool calling (PTC), published November 24, 2025, turns every return value into a string before placing it in the `tool_result` block. PTC is the Claude API feature in which Claude's code calls your tools from the code execution environment; the tutorial uses the Anthropic Python SDK's beta Messages API with `advanced-tool-use-2025-11-20`.

```python
if isinstance(result, list) and result and isinstance(result[0], str):
    content = "\n".join(result)
elif isinstance(result, (dict, list)):
    content = json.dumps(result)
else:
    content = str(result)
```

A non-empty list whose first item is a string is joined with newlines. Any other list, including an empty one, and any dict becomes JSON. Everything else, such as a number, goes through `str()`.